# Decision guide: managing conversation history in Claude Code

Old context in a Claude Code session is re-read on later turns, so it helps to choose what stays in the history. Match your situation to a command.

| Situation | Command | Effect |
|---|---|---|
| You have a quick side question | `/btw` | Answers it and adds nothing to the history |
| One part of the conversation has gone stale | `/rewind` | Opens a menu that can summarize that part |
| Two corrections of the same thing have failed | `/clear` | Starts over |
| The work will run over several days | `/rename oauth-migration` | Names the session for later |

**A passing question.** Use `/btw` when you want an answer but do not want the exchange to become part of the record that the task carries forward.

**A stale stretch.** The rewind menu is mainly for rolling code or conversation back to an earlier prompt, but it can also summarize a portion of the conversation. It is available in a local terminal session, through `/rewind` or by pressing `Esc` twice while the prompt is empty.

**A stuck fix.** Skip the third correction. It would mostly add to a history in which Claude already re-reads two failed attempts. Run `/clear`, then send a single better prompt that includes what you learned. This gives a better result almost every time.

**A long project.** Give the session a name from inside it, then return to it from your shell:

```bash
claude --resume oauth-migration
```

If the session you want is simply the latest one, no name is needed:

```bash
claude --continue
```